**Q: Can Claude Code work in a separate git worktree by itself? And why did it ask my permission to go into one I'd already made?**

Yes. Claude Code has a built-in tool called `EnterWorktree`. Called without a `path`, it creates an isolated git worktree and switches the session into it. Given a `path`, it skips creation and switches into a worktree that already exists.

The prompt you saw most likely came from where your worktree lives. When the target is outside `.claude/worktrees/`, Claude Code asks for your approval before Claude enters it. Entering a worktree moves the session's working directory and its write access to that location, so Claude Code checks with you first.